**Porting our Claude onboarding script from Python to TypeScript, and `client.user_profiles.create` doesn't carry over. What's the equivalent?**

The TypeScript SDK spells it `client.userProfiles.create`; `client.user_profiles.create(...)` is the Python SDK's name. Both create a user profile, the record that lets Claude API requests be attributed to one end customer. The returned profile's `id` is the user profile ID you send with that customer's requests. In Python:

```python
profile = client.user_profiles.create(name="Example Corp")
customer_profile_id = profile.id
```

Save the ID on your customer record, because creation isn't idempotent. On the Claude API, authenticate with a Developer API key or a `workspace:developer` token, from a person or service account with the developer role or higher. An Admin API key is the wrong credential.